A subagent file that never loads in Claude Code can have one of three logged faults: an invalid `name` (leading `-`, a `:` anywhere, or more than 256 characters), a `name` with no `description`, or YAML that fails to parse. For each, Claude Code skips the file and writes the error or reason to the debug log, which you see by running Claude Code with `--debug`. Subagents from plugins get more leeway, since a missing `name` or unparseable frontmatter can still result in the subagent loading under its filename.